A coding bootcamp instructor, Dele, publishes a Claude Code slash command that his students install. They forget to set up the tools it needs, or they run it twice by accident, and then they message him for help.

The command-development skill in the plugin-dev plugin (anthropics/claude-plugins-official) covers this in `marketplace-considerations.md`, under Distribution Design. A distributed command should be forgiving, meaning it anticipates and handles user mistakes. It should also be helpful, with clear errors, good defaults and excellent documentation.

The file's examples give Dele patterns to adapt. One checks for `git`, `jq` and `node`, names whichever are missing and lists installation links. Another looks for `.claude/operation-completed.flag` before acting. If that flag file exists, the command reports that the operation is already complete and explains how to re-run it.